When someone at Anthropic views your Claude Platform data and Access Transparency covers the access, you can follow up in two ways. The reason codes explain why the viewing took place, and the transparency log lets you verify the recorded event itself. The record you start from appears in the Activity Feed of the Compliance API, where it carries the name `anthropic_access`.